Pausing an agent is possible on a self-hosted Claude Managed Agents server, and it has two effects that clients can see. While the agent is paused, the `status` of its open sessions (`Status` in the C# and Go SDKs) is an object instead of a string. New sessions, messages, and tool confirmations for that agent return a `400` error.